At month end, an accounts receivable specialist has a stack of customer invoices to close against crypto payments. She does not want to repeat the setup for every one.

The `tres-invoice-bill-matching` skill, from the TRES Finance plugin for Claude Code, works as a loop. After a successful match, it tells Claude to ask "Match another?" and restart from Step 2, where the user supplies a transaction hash or an invoice or bill identifier. Step 1, the check that an ERP (accounting system) is connected, happens only once per session. To carry that choice forward, the skill caches the chosen ERP's `id`, `integratedApp` and `companyName` for later steps and for the loop. From her second invoice onward, she goes straight to identifying the next item.